`roles/storage.admin`, `roles/cloudkms.admin`, `roles/iam.roleAdmin`, and `roles/serviceusage.serviceUsageAdmin` together form the alternative to Project Owner when you set up customer-owned storage on Google Cloud Storage for Enterprise Frontier Safeguards (EFS, beta). You need all four on the Google Cloud project; a subset doesn't meet the requirement. The setup also calls for Terraform 1.9 or later and the Google Cloud CLI, and the project must be free of automation that removes custom roles, grants, or buckets.